The value `external_gateway` in Claude for M365 telemetry is what a Claude for Government sign-in always reports in place of a plan type. Users who sign in to the Office add-in with a Claude account report their Claude organization's plan type instead, for example `claude_team` or `claude_enterprise`. These values arrive at your OpenTelemetry collector in the `org.type` attribute of the `agent.query` span, the root span of each user turn. Other sign-in paths, the Enterprise Admin Console among them, leave the attribute out.